`ANTHROPIC_AUTH_TOKEN`, when filled from `ant auth print-credentials` in the Claude API's `ant` CLI, holds a short-lived OAuth token. Nothing refreshes a token automatically once it is passed through an environment variable. A long-running script has to call `ant auth print-credentials` again before expiry, and that command refreshes the token itself if needed.

```sh
set -a; eval "$(ant auth print-credentials --env)"; set +a
```